Sometimes every admin and owner of a Claude Platform or Claude Enterprise organization is unable to open the settings page for the IP allowlist (beta), so nobody can add an address or disable the list there. In Claude Enterprise, the people who count are owners and primary owners. The final recovery step is then to request that the allowlist be switched off by contacting Anthropic support at support.claude.com.